An organization can have zero data retention (ZDR) in place for Claude Code and still have one category of data kept. That category is productivity data, of which usage statistics are an example. It falls outside ZDR and may be retained under one condition, so an administrator listing what ZDR leaves uncovered should check whether that condition holds: metrics logging is enabled in Claude Code.